**Does my app's JWT belong in the `Authorization` header?**

*Our identity provider issues a JWT for our app. I was about to send it as a bearer header when refreshing Linked billing tokens.*

Put it in the JSON body. In a Linked billing refresh (Claude Platform OAuth, beta), that JWT is called the client assertion, and three body fields authenticate your app to `auth.claude.com`: `client_id`, your `clid_` ID; `client_assertion_type`, a fixed URN; and `client_assertion`. The remaining two fields are the grant type and the customer's current refresh token. In Python:

```python
request = {
    "grant_type": "refresh_token",
    "refresh_token": tokens.refresh_token,
    "client_id": "clid_01ABcDeFgHiJkLmNoPqRsTuV",
    "client_assertion_type": "urn:ietf:params:oauth:client-assertion-type:jwt-bearer",
    "client_assertion": Path(os.environ["CLIENT_ASSERTION_FILE"]).read_text().strip(),
}
```

Anthropic's sample reads the JWT from the file that `CLIENT_ASSERTION_FILE` names, as shown. A failed assertion comes back as `invalid_client`.